An unattended job that must grant or revoke the admin role in a Claude Console organization can't use an access token from a federation rule with the `org:admin` scope, because that token can't manage admins. This is one of two valid reasons to let API keys perform sensitive Admin API actions; the other is a tool with no ability to send access tokens. The price is that a leaked key becomes equally powerful, so the permission should end when the need does. Admins grant it through the API key exception.